**Q: Budgeting engineering time: does the number of user profiles we create for Enterprise Frontier Safeguards grow with our customer count, or stay flat?**

That depends on how the offering is classified. If it is promptable, the count grows with your customer list. Each end customer, meaning each customer you offer Enterprise Frontier Safeguards (EFS) to, gets a single user profile, or two if that customer serves Claude to its own customers.

A non-promptable offering on Claude Platform can stay much flatter. One user profile marked as non-promptable can cover all of its end customers except those who must be eligible, which are the ones who store their own safety data and review their own Safety Cases. Create a separate profile for each of them. For a non-promptable offering on a cloud platform, including Claude Platform on AWS, ask your account team before creating any profiles.